`country` and `reference_id` are optional fields in `external_user_details` on a Claude Platform user profile, and both describe the end customer. `country` is that customer's country, not yours. `reference_id` takes your own stable identifier for the customer and doesn't have to be unique. In the Python SDK:

```python
client = anthropic.Anthropic()

profile = client.user_profiles.create(
    external_user_details={"reference_id": "cust-8f2a1c", "country": "US"},
)
```